A sales team lead has a queue of automatically written outreach drafts in Reply.io. Some are ready to go, a few miss the mark, and others deserve a second attempt. He also needs to look after the material his team keeps for these campaigns.

Reply.io MCP for Claude, the plugin that connects a Reply.io account to Claude, supports working with Jason AI SDR, whose drafts are the ones in his queue. Through Claude he has three choices for a draft: approve it, reject it, or regenerate it. The good ones get approved, the poor ones rejected, and the near misses regenerated. The same plugin lets him manage playbooks, offers and knowledge bases for Jason AI SDR. After signing in with his Reply account, he can do this review from Claude instead of the dashboard.